Continuing a conversation in which a Model Context Protocol (MCP) tool drew a chart or took a screenshot means sending that picture to the API again as part of the unchanged assistant message. With the MCP connector (beta, header `mcp-client-2026-11-21`), these pictures sit in `mcp_tool_result` blocks. They are not exempt from counting: each one sent back is counted against the Messages API request's image limits.